**Four Setup Mistakes With `NewToolRunner` in Go, and Their Fixes**

`BetaToolRunner` is the beta helper in the Anthropic Go SDK that runs Claude's tool calls in a loop. These are four mistakes to check for in its setup code.

**Mistake 1: importing only the main SDK.** The tool constructor lives in a second package. Import both `github.com/anthropics/anthropic-sdk-go/v2` (package `anthropic`) and `github.com/anthropics/anthropic-sdk-go/v2/toolrunner`, keeping `/v2` in each path.

**Mistake 2: expecting one return value from the constructor.** `toolrunner.NewBetaToolFromJSONSchema(name, description, handler)` returns the tool together with an error. Assign both values and handle the error.

**Mistake 3: putting fields at the wrong level.** `Model`, `MaxTokens` and `Messages` go inside `BetaMessageNewParams`. `MaxIterations` does not: it is set directly on `BetaToolRunnerParams`.

**Mistake 4: building messages without the Beta types.** The runner's `Messages` field takes `[]anthropic.BetaMessageParam`, filled with the `NewBetaUserMessage` and `NewBetaTextBlock` helpers.

The code below avoids mistakes 2 to 4 and assumes both imports. Here `client` is an SDK client created earlier, and `getWeather` is a handler with the signature `func(ctx context.Context, input GetWeatherInput) (anthropic.BetaToolResultBlockParamContentUnion, error)`, where `GetWeatherInput` is the tool's input struct.

```go
weatherTool, err := toolrunner.NewBetaToolFromJSONSchema(
    "get_weather",
    "Get current weather for a city",
    getWeather,
)
if err != nil {
    log.Fatal(err)
}

params := anthropic.BetaMessageNewParams{
    Model:     "claude-opus-5-6",
    MaxTokens: 16000,
    Messages: []anthropic.BetaMessageParam{
        anthropic.NewBetaUserMessage(anthropic.NewBetaTextBlock("What's the weather in Paris?")),
    },
}

runner := client.Beta.Messages.NewToolRunner(
    []anthropic.BetaTool{weatherTool},
    anthropic.BetaToolRunnerParams{BetaMessageNewParams: params, MaxIterations: 5},
)
```

Building `params` as its own variable makes the two levels easy to see: the request is one value, and the runner's `MaxIterations` setting sits beside it.